**Does SEP-414 also cover forwarding `_meta` into HTTP headers?**

*I assumed the MCP tracing proposal handled that, plus reserving the key names. Is it all in one place?*

Those topics belong to two related proposals that SEP-414 names. SEP-414 itself, a Model Context Protocol (MCP) proposal created on 2025-04-25, documents how OpenTelemetry trace context travels in the `_meta` field. Forwarding `_meta` values to HTTP headers is the subject of SEP-2028, which builds on SEP-414. Reserved keys in `_meta` are the subject of SEP-1788, and SEP-414 says that SEP-1788 should be updated with `traceparent`, `tracestate` and `baggage` when SEP-414 is implemented.